Executor savings from an advisor, meaning how much less the working model spends when it can consult a second model, varied between two pairings on Anthropic's internal agentic-coding benchmark. In August 2026, Claude Opus 5 spent $1.26 USD less per attempt than alone at its default, against $2.47 USD of consultations with a pre-release Claude Fable 5.1, so about half was repaid. In September 2026, Claude Opus 5.5 with the released Claude Fable 5.1 spent $1.36 USD versus $1.38 USD alone at `high`, while consultations cost $1.55 USD.